**Q: I deleted a conversation in our Claude Enterprise workspace, so Anthropic no longer has any copy of it, right?**

That isn't a safe assumption. Deleting a chat on a Claude Team or Claude Enterprise plan takes it out of your visible conversation history, meaning the list of past chats you see in the product. Anthropic also retains data in its backend systems, so a chat disappearing from your view shouldn't be read as proof that it has been erased everywhere. The terms for that backend retention are set out in a separate Anthropic Privacy Center article. Since your organization is on Enterprise, it has one further option, which is to set custom retention timelines for its data.